**I'm an SRE, and I keep chasing slow requests and bad AI responses. How is ClickHouse Cloud supposed to help with that?**

This falls under what ClickHouse Cloud's Claude Marketplace listing calls observability. The listing says the service helps you find the cause of three kinds of problem: slow requests, failed workflows and poor AI responses. It describes the aim as giving developers, SREs (site reliability engineers) and their agents the evidence to resolve incidents and improve application behavior. There is also a claim about the telemetry itself, the data that your systems emit about their operation: according to the listing, ClickHouse Cloud keeps full-fidelity telemetry affordable to retain and fast to query.